A supplier has not been paid, and its counsel plans to write to the customer before suing. Meanwhile a similar letter has landed on his own desk from a former distributor.

Three commands in the litigation-legal plugin of Anthropic's Claude for Legal repository deal with demand letters. For the outgoing letter he starts with `/litigation-legal:demand-intake`, which gathers pre-drafting context: the parties, the facts and the leverage. Then `/litigation-legal:demand-draft` drafts the demand letter, with an FRE 408 (Federal Rule of Evidence 408) gate and .docx output. For the distributor's letter he uses `/litigation-legal:demand-received`, which triages an inbound demand, lays out options and runs a portfolio cross-check.

The drafted letter is not ready to send as it stands. Claude for Legal outputs are drafts for attorney review, and the lawyer verifies them and takes responsibility for anything that leaves the building.